"Allow members to export their own data" is one of two settings that must be on before users can import Claude Enterprise history into Claude Desktop on 3P, the desktop app running on a third-party inference provider. An Owner or Primary Owner turns it on in claude.ai under Organization settings > Data and privacy. A HIPAA-ready organization can't turn it on. The second setting is the import wizard, which an admin turns on for Claude Desktop. Both are off by default.